Yuki oversees both site reliability engineers and sales engineers. They say the coding assistant saves them time, yet the reports show almost no code changes from them, and she wants to know what they use it for.

Logging user prompts in Claude Code telemetry can show her. Anthropic says prompts are a good way to understand what a user base is trying to build, because not every unit of work is a pull request (PR). Its examples match her teams: an SRE troubleshooting an incident, or a sales engineer generating sample data for a live demo. Those sessions produce no PR but still accelerate the teams' workflows. User prompts are not logged automatically, because they may contain sensitive content, so Yuki's organization must specifically opt in before they appear.